**Skills, commands and agents defined**

A skill, in a Claude Enterprise plugin, consists of instructions and files, and Claude loads it when a task calls for it. A command is a saved prompt; a member runs it by typing `/` and then the command's name. An agent is a helper assistant that has instructions of its own and can receive part of a task from Claude. All three are component types that can be packaged in a plugin, the unit that the Plugins API inventories and manages for an organization's members.